**fast-agent, mcp-use and Eve: MCP Events delivery modes**

The frameworks fast-agent, mcp-use and Eve each support some delivery modes of the Model Context Protocol (MCP) Events extension, according to the community-maintained Extension Support Matrix. Events delivers subscribed upstream events by poll, push or webhook.

- fast-agent: poll and push only
- mcp-use: poll and webhook only
- Eve: webhook only

Most Events implementations in the matrix predate SEP-3415 reaching Final and track the draft specification.